A head of HR is sent a document about staff AI use and has to decide whether it is ready to post for employees or still being worked on.

The top of the document answers her. Output from the policy-starter skill, part of the ai-governance-legal plugin in Anthropic's claude-for-legal repository, carries this header:

```
DRAFT FOR INTERNAL LEGAL REVIEW — NOT FOR DISTRIBUTION
```

Along with the header, the skill tells Claude to include a sources block, a reviewer note and an adoption checklist. The skill says the header signals the scope of the audience: the output may be read beyond legal, by HR, IT or all staff, so the header is adapted accordingly. What she holds is a draft for attorney review and adoption. The skill does not finalize, distribute or publish the policy, so it is not yet something to circulate.